**Memories deleted with no approval prompt on Amazon Bedrock**

An agent that removes or rewrites memories without pausing for a person is behaving as its defaults allow in the Claude Managed Agents beta on Amazon Bedrock. Memory stores there aren't mounted as directories, so the agent works with a store through a toolset that you list among its tools. Calls from that toolset, deletes included, run unapproved when you set no policy, because its default is `always_allow`. The toolset's name is `memory_toolset_20261030`.